A tools programmer is writing a script that turns a role's permissions into a table, and he needs to know which identifier columns to fill for each sort of row. In the `anthropic_rbac_role_permissions` data source of the Anthropic Terraform provider (public beta), each item's `resource` object has one nested schema per kind, and every identifier field is a read-only string.

- `connector` has `connector_id`, the ID of the connector.
- `connector_scope` has `connector_id` and `scope`, the OAuth scope that the permission names.
- `connector_tool` has `connector_id` and `tool_name`, the tool's published name.
- `organization` has `organization_id`, the UUID of the organization.
- `all_connectors` has no fields.

His table therefore needs four identifier columns: `connector_id`, `scope`, `tool_name` and `organization_id`. A row of the `all_connectors` kind leaves all four empty.